# How to resume paused code in programmatic tool calling (Python SDK)

Programmatic tool calling, a stable Claude API feature, lets Claude call your tools from code it runs in a code execution container. It requires code execution tool version `code_execution_20260120` or later. When that code calls one of your tools, the API pauses and returns a `tool_use` block. You resume the code with a new Messages request.

1. Resend the whole conversation, including the assistant turn's `text`, `server_tool_use` and `tool_use` blocks, with `caller` kept on the `tool_use` block.
2. Append a user message made only of `tool_result` blocks. Set each `tool_use_id` to the `id` of the programmatic `tool_use` block.
3. Pass the paused response's container ID as `container`. Without it, the API rejects a request that has pending programmatic calls.
4. Repeat the original `tools` array. The paused code can't resume without the code execution tool, and these definitions apply for the rest of the turn.

This example uses `claude-opus-5-6`:

```python
import anthropic

client = anthropic.Anthropic()

response = client.messages.create(
    model="claude-opus-5-6",
    max_tokens=4096,
    container="container_xyz789",
    messages=[
        {"role": "user", "content": "Query customer purchase history from the last quarter and identify our top 5 customers by revenue"},
        {"role": "assistant", "content": [
            {"type": "text", "text": "I'll query the purchase history and analyze the results."},
            {"type": "server_tool_use", "id": "srvtoolu_abc123",
             "name": "code_execution", "input": {"code": "..."}},
            {"type": "tool_use", "id": "toolu_def456", "name": "query_database",
             "input": {"sql": "<sql>"},
             "caller": {"type": "code_execution_20260120", "tool_id": "srvtoolu_abc123"}},
        ]},
        {"role": "user", "content": [
            {"type": "tool_result", "tool_use_id": "toolu_def456",
             "content": '[{"customer_id": "C1", "revenue": 45000}, {"customer_id": "C2", "revenue": 38000}]'},
        ]},
    ],
    tools=[
        {"type": "code_execution_20260120", "name": "code_execution"},
        {"name": "query_database",
         "description": "Execute a SQL query against the sales database. Returns a list of rows as JSON objects.",
         "input_schema": {"type": "object",
                          "properties": {"sql": {"type": "string", "description": "SQL query to execute"}},
                          "required": ["sql"]},
         "allowed_callers": ["code_execution_20260120"]},
    ],
)
```